`requests` is the body parameter of the Claude API's beta `POST /v1/messages/batches` endpoint that lists the work in a Message Batch. It is an array with a minimum of 1 item and a maximum of 100,000. Every item is an individual request to create a Message and has two fields: `custom_id`, a string that identifies the request, and `params`, an object holding the Messages API creation parameters for it, including `model`, `max_tokens` and `messages`.